**Stopping a large batch from sending many tracing spans**

If a big Message Batch on the Claude API would send more tracing spans than you want, switch them off when you create the batch. Include a `traceparent` header on the create request and set its sampled flag to off. The spans that this suppresses are named `anthropic.messages.create`, and the API produces them for batch requests during processing. When Full content is in use, they also contain the prompts and replies of those requests.